The GNU General Public License version 3 is dated 29 June 2007 and carries a 2007 copyright of the Free Software Foundation, Inc. Its preamble describes it as "a free, copyleft license for software and other kinds of works." Everyone is permitted to copy and distribute verbatim copies of the license document, but changing it is not allowed. The text is reproduced in the third-party notices of the anthropics/skills repository on GitHub.